A dev server that lives in a subfolder goes undetected when a Claude Desktop Code tab session was started on the parent folder, because Preview works from the folder chosen at session start. Two fixes exist: open a session on the subfolder itself, or write a configuration entry by hand. Both manual entries and the setup that Claude detects automatically are kept at the root of the selected folder, in `.claude/launch.json`.